A developer at a museum is hand-building a URL to look up the Claude budgets of the two people in the archive department. Her helper function joins values with commas, and she wants to know whether that is the format to send.

It is not the format that the Spend Limits API for Claude Enterprise uses. List query parameters take bracket notation: the parameter name is followed by `[]` and repeated once for each value. Two user IDs look like this:

```text
user_ids[]=user_01AbCdEfGh&user_ids[]=user_01JkLmNoPq
```

Her helper should emit one `name[]=value` pair per item and join the pairs with `&`. The same notation appears on the API's other filters, `period[]`, `status[]` and `actor_ids[]`. If the results span several pages, these filters must stay the same throughout, because a pagination cursor is bound to the filters that issued it.